**Q: Quick rundown, please: what shipped when Anthropic released the Fable and Mythos 5 models, and who could use which?**

Both launched on June 9, 2026. Claude Fable 5 (`claude-fable-5`) was described at the time as Anthropic's most capable model open to all customers. Claude Mythos 5 (`claude-mythos-5`) was for Project Glasswing participants.

At launch the two models shared these specifications:

- a 1M token context window by default
- 128k max output tokens
- adaptive thinking, always on

Claude Fable 5 also came with a data condition. It required 30-day data retention and was not available under zero data retention.